The `search-strategy` skill of the enterprise-search plugin, in the GitHub repository anthropics/knowledge-work-plugins, sets an order for query broadening, which applies when initial queries return too few results. Claude removes constraints as follows:

1. Date filters, so the search covers all time
2. Source or location filters
3. Less important keywords
4. Everything else, keeping only the core entity or topic terms

Date filters therefore go first, and the core terms are what remain at the end.